**Multi-Factor Authentication scope (Specialized Access)**

The Multi-Factor Authentication requirement for Specialized Access in Anthropic's Cyber Verification Program (CVP) takes effect at the time of the customer's access to the CVP. Phishing-resistant multi-factor authentication must protect five things: all accounts that can sign in to the Granted Workspace (the workspace the grant covers) or hold credentials for it; Approved Users' accounts at the customer's identity provider; AWS, Google Cloud, or Azure identities that can call the model; administrative access to anything that issues or stores model credentials; and any virtual desktop or enclave used to meet the requirements.